**Can I enforce a "no edits here" rule with `bashEditDiff`?**

*My plan is a Claude Code PostToolUse hook that treats the Bash change list as the definitive record of whether a protected folder was touched. Any reason not to?*

Don't build enforcement on it. `tool_response.bashEditDiff`, the record of files a Bash command changed in a Git repository (Claude Code v2.1.269 or later), is best effort and in public beta. It can fail in both directions: Claude Code may miss a change or stop at the list's size limits, and it may include a file that a different process modified at the same moment. The shape of the field may also change.

Its proper use is pointing you at files worth reviewing. An absent path isn't proof that the file was left alone.